# Troubleshooting MCP programmatic tool calling

In programmatic tool calling, a Model Context Protocol (MCP) host runs a model-written script in a sandbox and brokers the script's function calls to MCP servers through generated wrappers.

**Symptom: a tool fails, but the script's `catch` block never runs.**
MCP reports a tool error inside a successful response marked `isError: true`, so code that watches only for transport failures misses it. Have the generated wrappers throw an exception when the flag is set; `try`/`catch` in the model's code can then handle it.

**Symptom: a tool that normally asks for confirmation runs silently from a script.**
The host is probably treating script approval as permission for everything the script calls, which it is not. The broker counts as the MCP host under the spec, so calls originating in the sandbox should face the same human-in-the-loop confirmation policy as direct calls.

**Symptom: one server's result reaches another server's tool unreviewed, although console output is truncated.**
Truncating output does not by itself prevent exfiltration. Treat results from one MCP server as untrusted input to any other, and run brokered calls through the input-review policy used for direct calls.

**Symptom: tool results no longer fill the context, but tool definitions still do.**
Add progressive discovery, which loads definitions only as needed. The model identifies the tools it needs through discovery tools, loads those schemas, and writes a single script that calls several tools in one execution pass. The pairing keeps the token cost low for definitions as well as results.